**Short on time: if I do only one of the automated scan or the manual code read for preserved thinking, which?**

The manual read. Running `prefix_diff.py --scan` over the repository is optional, whereas reading the code by hand is mandatory no matter what the scan reports. You are looking for anything that changes content already sent, because Claude API models with preserved thinking, such as Claude Mythos 5.2, check each `thinking` block against the prompt, tools and messages before it. Nine areas make up the checklist:

- prompt assembly
- tool declaration
- history management
- injection (text added for one request only)
- modes such as plan or read-only
- tools listed in the prompt
- persistence and resume
- thinking handling
- sessions